Twenty model IDs across five families can have their Claude API activity traced in an observability platform. The two Haiku IDs are `claude-haiku-4-5-20251001` and `claude-haiku-5-5`. Fable has `claude-fable-5`, `claude-fable-5-1` and `claude-fable-5-2`. Mythos has `claude-mythos-preview`, `claude-mythos-5`, `claude-mythos-5-1` and `claude-mythos-5-2`. Sonnet covers `claude-sonnet-4-6`, `claude-sonnet-5`, `claude-sonnet-5-5` and `claude-sonnet-5-6`. Opus covers `claude-opus-4-5-20251101`, `claude-opus-4-6`, `claude-opus-4-7`, `claude-opus-4-8`, `claude-opus-5`, `claude-opus-5-5` and `claude-opus-5-6`. Together they make up the supported models for Claude API OpenTelemetry export.